**Q: I do most of my work in Claude Code and would love to query protein data from there. Is there a step I need to take before mgdb works in it?**

There is one: add mgdb on claude.ai first. The mgdb plugin, which gives Claude read-only access to a database of proteins from genomes and metagenomes in public sequence archives, can be used in Claude Code only after it has been added on claude.ai. You sign in with a Claude account on a Free, Pro, Max, Ultra, Team or Enterprise plan; Claude Console accounts are not accepted. The plugin is in beta, and hourly limits apply.